**`cache_creation_input_tokens` when a system message is first cached**

`cache_creation_input_tokens`, part of the usage in a Claude Messages API response, counts tokens written to the prompt cache. On the first request whose last system block carries `cache_control`, it equals the token count of the complete system message, with any embedded document such as a legal agreement included. Alongside it, `input_tokens` covers just the user message, and `cache_read_input_tokens` is 0 because a first request has no cache hit.